**Case review by** is a field in a workspace's side panel on the Workspaces page of the Claude Console. In Enterprise Frontier Safeguards (EFS), a beta feature of Claude Platform, it shows whether Anthropic Human Review is off after you attach the workspace to customer-owned storage, a bucket in your own cloud account. The value to look for is **My organization**. Turning Anthropic Human Review off can take up to 2 hours. If the field doesn't read **My organization**, contact your Anthropic account team before you send real traffic.